`CLAUDE_CODE_AUTO_MODE_MODEL` names a model for Claude Code's auto mode classifier requests, and it is subject to `availableModels`, the allowlist that administrators use to restrict model selection. When the allowlist blocks the model in this variable, Claude Code ignores the variable. It then picks the model for classifier requests as if you hadn't set the variable at all.